**Comparison: two skills for self-hosted language models**

The AWS Startups Solution Architecture plugin in the Claude marketplace has two skills for startups that host a language model themselves. Their names are self-hosted-llm-batch-inference and self-hosted-llm-serving. One deals with offline work, and the other deals with a decision about online serving.

| | self-hosted-llm-batch-inference | self-hosted-llm-serving |
|---|---|---|
| Mode | Offline inference that recurs and tolerates latency | Online serving |
| Model | A self-hosted 1B to 8B generative language model on AWS | An open-weight or fine-tuned LLM |
| The startup's condition | It has no dedicated ML platform team | It pays for every GPU replica from a fixed cost ceiling and cannot commit to capacity for years |
| The startup's position | It needs the recurring inference | It is deciding whether to serve the model online |

Each startup condition in the table echoes part of the plugin's definition of a startup. That definition rests on technical constraints: a team without dedicated platform or security staff, a cost ceiling that is someone's runway, and a deadline set by a funding milestone. The batch skill assumes the missing team, in this case a machine learning (ML) platform team. The serving skill assumes the limit on money, since the startup funds each GPU replica from a fixed ceiling and multi-year capacity commitments are out of reach.